A portfolio manager covering AI, fintech and biotech asks how many companies a weekly funding slide should draw on. The funding-digest skill in the S&P Global plugin gives a target and a reason: keep the company universe, the set of companies checked for rounds, manageable. It aims for 15–40 companies per sector, and the count refers to resolved, operating companies. Resolved means that S&P Global's identifier system recognized the name, and operating means that the `status` field reads "Operating", so unresolved names and subsidiaries do not count toward the range. For a digest that spans several sectors, like the manager's three, the skill says the total might reach 50–100+ companies.